A mistaken merge would place one fund's numbers under a different fund's name, so fund identity has to be decided before rows from two sources are combined. Positions qualify as a single fund when three things hold: their names are identical apart from case, spacing and punctuation; the fund number or series is the same; and the share class matches or neither source states one. Such pairs are combined with no confirmation from the advisor, while names differing beyond a near-match stay separate funds without a question. This same-fund test belongs to alts-brief, a skill in Anthropic's Claude for Financial Advisors plugin.